With `max_uses` set, the beta advisor tool (Claude Messages API, header `advisor-tool-2026-03-01`) allows only that many consultations in one turn. The value is an integer, and omitting it means no limit. After the executor model, which performs the task, has used its allowance, any additional call to the advisor model yields an `advisor_tool_result_error` whose `error_code` is `"max_uses_exceeded"`, and the executor carries on with no new advice. Managed Agents has no such option.

```json
{
  "type": "advisor_20260301",
  "name": "advisor",
  "model": "claude-opus-5-6",
  "max_uses": 3
}
```